A comic-book publisher exposes two internal servers to claude.ai, with routes named `docs` and `search`. Its engineer drafted a certificate request that lists `docs-mcp.example.corp` and goes through an intermediate signer.

Both choices need to change for "Your own server certificate" on a Claude Enterprise MCP tunnel. Issue `tls.crt` and `tls.key` directly from the self-signed root certificate authority (CA) dedicated to the tunnel, and meet all the server certificate requirements. The names come from the tunnel domain, which is on the tunnel's page in claude.ai. The certificate names one of these:

* The wildcard `*.<your-tunnel-domain>`
* Each route's hostname

For the domain `abc123.tunnel.anthropic.com`, the wildcard is `*.abc123.tunnel.anthropic.com`. The per-route form names `docs.abc123.tunnel.anthropic.com` and the matching hostname for the `search` route, so that every route is covered.